A paralegal at a small software firm is asked whether a contributor promises that submitted work is sound when agreeing to the terms in Anthropic's claude-code-playground GitHub repository. He opens the Individual Contributor License Agreement v2.2 and turns to section 6, Support and Warranties.

The default there is that no warranty is given. Contributors provide their Contributions, meaning original work intentionally submitted to Anthropic, PBC for inclusion in or documentation of its products, on an "AS IS" basis. They come without warranties or conditions of any kind, either express or implied. Four are named, without limitation: title, non-infringement, merchantability, and fitness for a particular purpose.

His summary also has to record the two exceptions. The disclaimer applies "unless required by applicable law or agreed to in writing," so a legal requirement or a written agreement can change the outcome.